Token-by-token rendering in the road trip planner (anthropics/claude-quickstarts) depends on both the organization and the SDK. If a reply appears all at once, check two things. First, confirm the org is enrolled in the Claude Managed Agents update, since the streaming gate may be closed. Second, upgrade `@anthropic-ai/sdk`, because an older stream parser discards `event_start` and `event_delta` events it doesn't know. A closed gate gives no error: it silently ignores the `event_deltas` parameter.